Nadia manages renovations for two apartment buildings. While working on the Elm Street building last week, she explained to Claude which contractor handles the plumbing, and she would rather not keep a cheat sheet to paste into every new task.

If she does this work in a Claude Cowork project, a workspace that groups related tasks, memory helps. Memory is enabled for Cowork projects, so Claude can remember context from tasks she has run in a project and apply it to future tasks in that same project. A later Elm Street task can draw on the earlier explanation.

What Claude learns in one project doesn't carry over to other projects. If Nadia keeps Harbor Road as a separate project, she gives it the contractor details it needs there. A project does also share memory with her chats outside of projects.